**Q: Side project time. Do I need a separate budget for Claude API calls, or does my Ultra subscription help at all?**

It helps. Claude Max, Ultra, and Team plans include monthly credits for the Claude API, meant for building and running your own applications and agents. To claim them, you link a Claude Console organization to your plan; the Console is at platform.claude.com. After that, credits arrive in the linked organization every billing cycle, or every month if your plan is annual. Ultra's amount is $200 USD a month. One restriction matters when you pick where to build: these credits aren't available on any cloud platform, even if you use the Claude Console with that platform.